An HTTP 400 response while adding a service account to a workspace in the Claude API can mean that the workspace is archived, because archived workspaces return that status. A service account that has itself been archived is also turned away, since archived service accounts cannot be added. Both rules apply to `POST /v1/organizations/service_accounts/{service_account_id}/workspaces`, the Add Workspace To Service Account endpoint.